**How to prepare an MCP client for servers it has never encountered**

A Model Context Protocol (MCP) client often has to connect to a server that a user found independently, where the client developer has never heard of the server and the operator has never heard of the client. SEP-991, an MCP proposal created 2025-07-07, addressed this case with Client ID Metadata Documents. The SEP is a historical record, and the current MCP specification gives today's requirements.

**Confirm the fit.** Where a relationship with the server already exists, pre-registration (registering the client manually with that server) remains optimal. For unknown servers it breaks down: the server may not exist when the client ships, and asking users to register forces them to manage credentials by hand.

**Host the document.** Publish JSON metadata at an HTTPS URL and use that URL as the `client_id`.

```json
{
  "client_id": "https://app.example.com/oauth/client-metadata.json",
  "client_name": "Example MCP Client",
  "redirect_uris": [
    "http://127.0.0.1:3000/callback",
    "http://localhost:3000/callback"
  ],
  "token_endpoint_auth_method": "none"
}
```

Hosting the document is the client's only advance step. It needs no prior knowledge of servers and no pre-coordination, since trust flows from its domain and not from an earlier registration.

**Choose a recognizable name.** Once the document validates, the authorization server shows `client_name` on the consent page that the user approves.

**Complete the exchange.** Receive the authorization code at the `redirect_uri`, trade it for an access token with the same URL as `client_id`, and send MCP requests to the MCP server with that token.